**How do I download the actual entries in the Access Transparency log, and how are they framed?**

Read an entry bundle from the Compliance API:

```
GET /v1/compliance/transparency_log/tile/entries/{index}
```

A bundle holds consecutive leaf entries of the transparency log (beta), where a leaf is one event's entry. The body is `application/octet-stream`. Ahead of each entry sits its length as a big-endian `uint16`, per C2SP tlog-tiles, so you read the length, read that many bytes, and repeat.

Bundles match hash tiles in addressing, partial form, caching, and errors. For example, the `.p/{width}` suffix marks a partial bundle, a malformed address returns `400`, and a position beyond the current tree size returns `404`.